On Google Cloud (Anthropic managed), the beta Get a Model endpoint is served from `claude.googleapis.com` and returns information about one Claude model. The URL includes a project, the `global` location and a workspace before `invoke/v1/models/$MODEL_ID`:

```bash
curl https://claude.googleapis.com/v1/projects/$ANTHROPIC_GOOGLE_CLOUD_PROJECT/locations/global/workspaces/$ANTHROPIC_GOOGLE_CLOUD_WORKSPACE_ID/invoke/v1/models/$MODEL_ID \
    -H 'anthropic-version: 2026-10-21' \
    -H "Authorization: Bearer $(gcloud auth application-default print-access-token)"
```

The bearer token is produced inline by the `gcloud` command, and the version header is set to `2026-10-21`.